Compliance API Activity Feed events give customers who use customer-managed encryption keys (CMEK) visibility into preservation outside their key. In narrow cases Anthropic may preserve specific records under Anthropic-managed encryption, and every such instance generates a corresponding event. The event includes a reason code that conveys the purpose of the preservation.